`ANTHROPIC_ENVIRONMENT_ID` supplies the environment ID in this Python SDK example, which reads the queue of a self-hosted Claude Managed Agents environment (beta). The script prints `depth`, the items waiting to be claimed, and `pending`, the items claimed but not yet acknowledged. Run it outside the worker host, authenticated with your organization API key.

```python
import os

import anthropic

client = anthropic.Anthropic()

stats = client.beta.environments.work.stats(os.environ["ANTHROPIC_ENVIRONMENT_ID"])
print(f"depth={stats.depth} pending={stats.pending}")
```